Approval mode is the default starting state of every workflow in Claude for Small Business, Anthropic's package of connectors and ready-to-run workflows for small business owners. In this mode Claude drafts the work, stages it, and then waits for the owner's OK. An owner who has become comfortable with a workflow can let it run on its own. That choice is made one workflow at a time, and the owner can switch it back whenever they want.